A freelance developer named Idris needs to hand his client a container image of the Express service that talks to Zoom, and he wants a starting point for packaging it. The Server-to-Server (S2S) OAuth with Redis example in the partner-built Zoom plugin (anthropics/knowledge-work-plugins) includes a Dockerfile, the recipe Docker uses to build an image:

```dockerfile
# Dockerfile
FROM node:18
WORKDIR /app
COPY package*.json ./
RUN npm install
COPY . .
CMD ["node", "index.js"]
```

The image starts from `node:18` and uses `/app` as its working directory. It copies the `package*.json` files, runs `npm install` to fetch dependencies, and then copies the rest of the source. The container launches with `node index.js`, because `index.js` is the example's main application file, where Express starts and connects to Redis.